**Error: "Computer use is in use by another Claude session"**

This Claude Code error appears when a different Claude Code session holds the lock for computer use, the feature that lets Claude click, type, and view the screen on macOS. That session keeps the lock until it exits, so the fix is to exit it. A crashed session is handled differently: Claude releases the lock automatically once it detects that the process is no longer running. Computer use in the CLI needs macOS 14 or later and is offered on Pro, Max, and Ultra plans, with a public beta for Team and Enterprise.